Setting specific lot disposal rules in TRES Finance does not add to what is there: every rule already attached to the outflow sub-transaction is replaced by the new list. Claude, following the tres-cost-basis skill for Claude Code, asks the user to confirm each time before making this change. The outflow is identified by `subTransactionId`, the new list consists of `SpecIdRuleInput` entries, and the mutation that receives them is `setSpecIdRules`.

```graphql
setSpecIdRules(
  subTransactionId: $subTransactionId,
  specIdRules: $specIdRules
) {
  success
}
```